**Custom conversation retention period: what an edit does**

The custom conversation retention period, when edited, acts on Compliance API local sessions (Claude Enterprise sessions on users' machines) in two ways. Visibility reacts at once: as soon as the setting changes, the endpoints stop returning activity older than the organization's current period. Storage depends on history: each captured message is kept for the period that was in effect when it was captured. A later increase therefore cannot restore content that has already expired.